**Why extra keys from a hook disappear**

Keys that a hook adds to a tool's input can vanish in the TypeScript Claude Agent SDK if they are unknown keys. Starting with release 0.3.300, input handed back by PreToolUse and PermissionRequest hook callbacks went through the validation applied to input from Claude itself, which discards them. Nothing changed for `canUseTool`. The hook return value subject to this check is `updatedInput`.